# Timeline: the user's part in a Claude Security attack surface analysis

This timeline follows the attack surface analysis in the Claude Security plugin for Claude Code from the user's side.

**While it runs.** The analysis should be run in auto mode, with Claude Code left open until the end and the checkout left alone. Changing the checkout normally causes a stop after the current stage, and the report then reads `unverified`.

**As findings are checked.** Every finding needs a recorded trace through the code. A second agent, working without that trace, tries to show that the finding is wrong. The report counts as findings only those that this agent confirms, and it keeps refuted and unresolved ones in a separate listing.

**When changes are applied.** Proposed changes arrive as patch files, and the user decides when to apply them. None has been tested, so each needs to be read first. The patch for the regression suite, which the analysis supplies for testing patches, goes in ahead of the others. The user runs that suite both before and after applying the patches that it covers.

**After code shifts.** A finding's id, `claudeSecurityPluginFindingId`, changes whenever the line of that finding moves.

**If anything is to be disclosed.** The user handles it. The agents have been told to publish nothing and to report nothing.